A nonprofit on Claude Enterprise keeps forty saved report definitions in a config file, each listing filters and groupings for the legacy Claude Enterprise reports. The volunteer developer fears retyping them all for the beta Usage and Cost Analytics API.

Most of the file can stay as written, because filter and dimension names and values carry over with only two exceptions. First, `user_ids[]` is renamed `actor_ids[]`; the tagged `user_...` IDs inside it are the same. Second, usage from Claude Tag now comes back with `product: "claude_tag"` in place of `product: "claude-tag"`. The `products[]` filter accepts either spelling, so saved filters with the hyphen keep working. Any code that compares the `product` value in a response has to expect the underscore form.